**Q: Someone told me Firecrawl merged roughly four out of five pull requests Claude opened through Claude Tag. Is that accurate?**

Yes, by the numbers in Anthropic's Firecrawl case study. Starting in late June 2026, Claude opened 773 pull requests for Firecrawl through Claude Tag, Anthropic's agent for team channels. As of November 5, Firecrawl's team had reviewed and merged 620 of them, which is about 80%. The case study works that out to an average of more than 30 merged changes a week.

It also reports that the pace was growing. In October alone, Claude opened 310 pull requests through Claude Tag, and the team merged 252.